The change-request skill belongs to the Operations plugin in Anthropic's GitHub repository anthropics/knowledge-work-plugins, where it is defined in the file `operations/skills/change-request/SKILL.md`. It produces a structured change management request that contains an impact analysis, a risk assessment and a rollback plan. A user runs it as a slash command and follows the command with a description of the change, which matches the skill's argument hint, `"<change description>"`. The skill gives its usage as:

```
/change-request $ARGUMENTS
```